**I assumed a Managed Agents session with overrides gets some throwaway agent ID, and that `version` is mandatory. True?**

Neither holds. In Claude Managed Agents (beta), an `agent_with_overrides` object changes an agent's configuration for one session, and its `id` names the existing base agent. `version` is optional: include it to build on a particular version, or drop it to use the agent's latest. In the create response, `agent.id` and `agent.version` continue to identify that base agent and the version the overrides were applied to, which is how you trace the session to its origin. In Python:

```python
session = client.beta.sessions.create(
    agent={
        "type": "agent_with_overrides",
        "id": agent.id,
        "version": 1,
        "system": None,
    },
    environment_id=environment.id,
)
print(session.agent.id, session.agent.version)
```